A developer at a company that sells a contract-drafting tool has been asked to let customers pay for their own Claude usage. She has mocked up a gray "Connect billing" control on the settings screen and is guessing at its wording, color and icon.

The arrangement she is building is Linked billing, a beta feature of Claude Platform OAuth apps on the Claude API, in which a customer's Claude organization approves an app and pays for that usage at its own rates. Anthropic supplies a button for it, labeled "Link your Claude organization", and specifies its HTML, CSS, colors and logo. She can replace her mockup with that design, which is published at https://platform.claude.com/docs/en/manage-claude/oauth-apps/buttons#linked-billing.

The approval itself happens outside her product, on `auth.claude.com`. There, a person with the Admin or Billing role selects the Claude organization to link. Endpoints, parameters and behavior can change during the beta.